Updating an alert setting in Zoom Phone breaks the naming habit seen in many Zoom OAuth scopes, where an update endpoint carries `update` as its action word. The Zoom plugin's granular-scopes reference, found in Anthropic's knowledge-work-plugins repository, lists `patch` in that position instead. The two scopes it gives for this endpoint are:

```
phone:patch:alert_setting:admin
phone:patch:alert_setting:master
```